Does qualifying for zero data retention (ZDR) also bring a Claude Platform feature under HIPAA readiness? Not for web browsing through an application-run browser. There, the ZDR answer is Eligible, limited by restrictions for Covered Models, while the HIPAA answer stays Not eligible, even though such requests are not blocked. These two answers belong to the browser use tool, the client toolset declared as `browser_toolset_20260801` in the Messages API.